While reading the setup for an agent-and-database tutorial, a graduate student in information retrieval sees two more key names. She has neither and wonders whether she can run the notebook at all.

She can. In `CMA_with_mongodb_atlas.ipynb`, the MongoDB cookbook for Claude Managed Agents in anthropics/claude-cookbooks, a provider key is optional. The key can be `MDB_ATLAS_API_KEY` or `VOYAGE_API_KEY`, and it only enables two things: the live-embedding path and the reranker path.

The required settings are different ones. The notebook needs `ANTHROPIC_API_KEY` in the environment and `MONGO_URI` set to a MongoDB Atlas SRV connection string, for which an M0 free cluster works. With those two she can begin. If she later wants to try live embeddings or reranking, she sets one of the two provider keys.